Late in a migration, Tomasz tried to remove a storage entry from his team's Claude organization and got an HTTP 400. He assumed that an error meant nothing had changed and made a note that the storage was still safe to keep.

That assumption can be wrong. His call was Delete External Storage, a beta endpoint of the Claude API (`DELETE /v1/organizations/external_storage/{external_storage_id}`), and the storage was in the `draining` state. For `draining` storage, the 400 can mean that this very delete started a removal, and such a removal can't be undone. The way to find out is to get the storage and look at `status.removal_started`. If that field is true, the removal is under way, and Tomasz finishes it by sending the same delete request again later.